**A colleague mentioned `anthropic[aiohttp]` when we were tuning our async Claude pipeline. What does that install, and why would we want it?**

That pip extra adds `aiohttp` as an alternative HTTP backend for the Anthropic Python SDK. Out of the box the SDK uses `httpx2`; for async code, switching to `aiohttp` is the way to get improved performance and better concurrency. Install it like this:

```bash
pip install "anthropic[aiohttp]"
```

Once it's installed, select the backend when you construct the async client by passing `http_client=DefaultAioHttpClient()` to `AsyncAnthropic`. Both names import from `anthropic`. Your `await client.messages.create(...)` calls keep the same arguments.